**I have an MCP server named `rooms` at user scope, and my team just committed one with the same name in `.mcp.json`. Which does Claude Code run? Both?**

Only one. When the same name is saved at several scopes, Claude Code picks a single entry by this order: local first, then project, then user. Your team's `.mcp.json` entry is project scope, so inside that repository it outranks your user-scope entry. There is one condition in interactive sessions: the project entry takes over only after you approve it. Before approval, Claude Code keeps using your own user-scope `rooms`. A local-scope `rooms` for that project would come ahead of both.